**Test plan: a hand-written pager for Claude API list endpoints**

These cases cover a client that calls Claude API list endpoints over plain HTTP. A cursor is an opaque string that the API hands back so that the next request can fetch an adjacent page.

1. **Partial results.** Mock a response with a full `data` array and a non-null `next_page`. The client must ask again, because `data` holds one page, which may be less than the whole collection.
2. **Page size.** On an endpoint with `page` cursors, send `limit` and assert that no page holds more items than that. The value is a ceiling per page and does not cap the total.
3. **Placement.** Assert that `limit`, `page` and `order` travel in the query string, and that `next_page` and `prev_page` are read from the response body.
4. **Stopping.** When `next_page` is `null`, nothing remains, and the loop must end.
5. **First page.** For `GET /v1/sessions` (the beta Sessions API of Claude Managed Agents), expect `prev_page` to be `null` on page one. The client must not require that field elsewhere, since no other endpoint returns it.
6. **Sorting.** Where an endpoint supports sorting, run once with `order=asc` and once with `order=desc`. Then change direction in the middle of a run and assert that the client drops its saved cursor. A `page` value is valid only with the `order` that produced it.
7. **The other scheme.** Point the client at the Models API, the Message Batches API or one of several Admin API endpoints. These take `after_id` and `before_id` in place of `page`, and they answer with `has_more`, `first_id` and `last_id` in place of `next_page`.

Build each mock from the endpoint's reference page, which gives its exact pagination fields.